**Lab exercise: extend a Claude refusal retry so that it continues the answer (Python)**

*Starting point.* Fallback credit is a beta feature of the Claude Messages API that discounts a retry on another model after a refusal. Here, `send(model, messages, token=None)` is a helper that calls `client.beta.messages.create` with `betas=["fallback-credit-2026-07-01"]` and passes the token as `fallback_credit_token`. The code asks `claude-opus-5-5`, retries on `claude-opus-4-8` after a refusal and prints the final response's model:

```python
response = send("claude-opus-5-5", messages)
details = response.stop_details
if details and details.type == "refusal":
    token = details.fallback_credit_token
    response = send("claude-opus-4-8", messages, token)
print(response.model)
```

*Task.* Besides `fallback_credit_token`, a refusal's `stop_details` has `fallback_has_prefill_claim`. When it is `true`, the second model can continue the partial answer. Change the code to use it.

*Requirements.* Add the refused `content` as a single assistant message at the end of `messages`. Remove tool calls that have no result first, and trim trailing whitespace second.

*Solution.*

```python
def continuation(content):
    blocks = [block for block in content if block.type != "tool_use"]
    if blocks and blocks[-1].type == "text":
        blocks[-1] = blocks[-1].model_copy(update={"text": blocks[-1].text.rstrip()})
    return {"role": "assistant", "content": blocks}


if details and details.type == "refusal":
    token = details.fallback_credit_token
    if details.fallback_has_prefill_claim:
        messages = [*messages, continuation(response.content)]
    response = send("claude-opus-4-8", messages, token)
```

*Discussion.* The helper filters `tool_use` blocks before it inspects the last block, so a text block that becomes last after filtering is also stripped. With the assistant message in place, the fallback model resumes from the partial text, and server tools that already ran don't run again. When the flag isn't true, `messages` stays unchanged. Some refusals come with no token at all, and retrying one of those can run server tools again and bill for them again.